**When hunting for whatever invalidates thinking blocks on Claude Sonnet 5.5, is reading our request-builder code enough, or do I have to replay traffic?**

Code alone is the weakest of three kinds of evidence. For history edits that break preserved thinking, the ranking is: first the API's own diagnosis, second the diff of consecutive request bodies, third the code. The order of work is different from the ranking, though. Do the diff and the code read early, because they show where to look before you spend money on replays. They are useful again afterwards: once the API has named the shape of a break, for example `pattern=first_message_rewritten` in the Claude API's diagnosis header, the diff and the code are what narrow it to a specific line.